**Which environment variables point a self-hosted Claude Managed Agents server at a Claude-compatible gateway? We deploy with Docker Compose.**

When the gateway takes Claude API requests with one long-lived credential, keep the default provider and set two things. `ANTHROPIC_BASE_URL` holds the gateway's address. `ANTHROPIC_API_KEY` or `ANTHROPIC_AUTH_TOKEN` holds the credential that the gateway expects. If you pick the token, remove `ANTHROPIC_API_KEY` in the same change, or the server sends that key instead.

On Docker Compose, write the variables in `.env` and not in your shell. Values in your shell override `.env`, so clear them for every `docker compose` command with this prefix:

```bash
env -u ANTHROPIC_BASE_URL -u ANTHROPIC_API_KEY -u ANTHROPIC_AUTH_TOKEN docker compose up -d
```

After editing `.env`, use `docker compose up -d`, since a restart doesn't reread the file.